**The vocabulary of a model specification, illustrated with Claude Opus 5**

A handful of terms describe what any Claude model can take in, produce and know. Claude Opus 5 (`claude-opus-5` on the Claude API) supplies the values here.

The *context window* of Claude Opus 5 is 1M tokens. Tokens convert to words at a rate set by the tokenizer. On the current tokenizer, which arrived with Claude Opus 4.7, a million tokens holds roughly 555k words, or about 2.5M Unicode characters. Models from before that change fit about 750k words in the same count.

*Max output* limits what the model writes in a response. On the synchronous Messages API, the Claude Opus 5 limit is 128K tokens. Output is text only, while input may combine text and images.

*Thinking* names the mode in which a model thinks. Claude Opus 5 uses adaptive thinking: the model itself settles how much thinking a request gets, and the developer influences it through the effort parameter. *Default effort* is that parameter's default on the Claude API, which is `high` for this model. The related term *extended thinking* refers to something else, the manual `budget_tokens` mode found on earlier models.

Two cutoffs describe knowledge. The *reliable knowledge cutoff* is the date through which a model's knowledge is most extensive and reliable. The *training data cutoff* is listed separately. For Claude Opus 5, the two fall in the same month, May 2026.

An application does not have to copy limits by hand. The Models API lets code query a model's limits and capabilities programmatically.